Reading a script as reference is the treatment reserved for complex logic in an Agent Skill, the bundle of instructions and files that Claude uses on Claude Platform. The alternative is running the script. Because one file could be handled either way, the Skill's instructions should state which is meant. These two lines name the same file and ask for different things, the first for reading and the second for execution:

```markdown
See `analyze_form.py` for the field extraction algorithm
Run `analyze_form.py` to extract fields
```